An agent that checks campsite availability has a helpful habit built into its driver. After reconnecting to the hosted browser service, it returns a message reading "reconnected to" followed by the whole session address, and writes the same line to the application log.

Both outputs need trimming. For the beta browser toolset in Claude's Python and TypeScript SDKs, two values must stay out of what a driver emits: the hosted browser provider's API key and the session's connection URL. The URL counts because it can contain a key.

The rule covers three places: logs, tool results, and error text. The SDK builds each `tool_result` from what the driver returns, so the address in that message would go into the result. The developer should report the reconnection in plain words with no address, drop the URL from the log line, and check error messages for both values.